Getting an autonomous agent to run its first task with Claude Managed Agents, a beta feature, follows a set order. A session refers to an agent and an environment, so those two are created beforehand: the agent says which model, system prompt and tools to use, and the environment says what sandbox to run in. Starting the session comes third, and sending a message while streaming the response comes last. Python SDK users find these stages under `client.beta.agents`, `client.beta.environments`, `client.beta.sessions` and `client.beta.sessions.events`, in that order.